**When a project's files move to a new computer and when they don't**

Folder location decides whether a project's files travel when you move Claude Desktop data in Claude for Government. Files come along when the project's folder sits directly inside the app's `Projects` folder (`Claude/Projects` in your home folder by default), and not otherwise. The project and its instructions move either way. After the import, Claude follows the instructions only once you accept them, and Chat can use the files after you add the folder again and start a new chat. These rules apply to the export zip file.